Looking up an end customer's trial by Zoom account number or trial ID requires the same OAuth scope as listing a Zoom partner's paid or trial subscriptions. So does retrieving a subscription's details, or its changes and versions, by subscription number. These five calls form the Subscription group of the Zoom Commerce API, and the granular scopes reference in the Zoom plugin for Claude maps all of them to `zoom_commerce:read:subscription:admin`.